**Q: My bulk script was adding people to a Workspace over the Claude API, then started getting 400s with `workspace_member_limit_exceeded`. What happened?**

The Workspace has reached the member limit that Anthropic set for it. The Create Workspace Member endpoint of the Claude API (`POST /v1/organizations/workspaces/{workspace_id}/members`) returns the error code `workspace_member_limit_exceeded`, with HTTP status 400, in that situation.

The code appears in the response body as the value of `error.details.error_code`, so your script can check that field to identify this case. The endpoint can also return the API's general HTTP errors, which makes the code a more specific signal than the 400 status alone.